**Q: Just turn thinking off and tell the model to stop narrating, right? Seems like the obvious speedup on the Claude API.**

The Claude Cookbook's latency optimization guide (November 2, 2026) rejected both for its example agent. Thinking off failed the accuracy bar at every effort level. A no-commentary prompt had nothing to cut, because the agent wrote almost nothing between tool calls. Two related levers were also ruled out. Per-turn effort, which tunes effort turn by turn, didn't fit because each task was one job at one difficulty. Sonnet 5.5's `between_tools`, which skips the up-front think, didn't apply because the agent's replies opened with a lookup and had no up-front think to skip. Run an accuracy eval on your own tasks before disabling thinking.